`Proxy.Type.HTTP`, the type passed to `java.net.Proxy` when configuring a proxy for the Anthropic Java SDK, carries HTTPS requests as well as HTTP ones. The configuration below is therefore suitable for HTTPS traffic. It supplies no credentials: if the proxy asks for a password, add a `proxyAuthenticator()` call on the same builder next to `proxy()`.

```java
AnthropicClient client = AnthropicOkHttpClient.builder()
    .fromEnv()
    .proxy(new Proxy(Proxy.Type.HTTP, new InetSocketAddress("proxy.example.com", 8080)))
    .build();
```